**Identifying where a new Managed Agents thread came from**

New threads in a Claude Managed Agents session come from spawned subagents (in multiagent sessions), from advisor consultations and from workflow runs. A client can sort them with two clues. A non-null `workflow_run_id` points to the workflow run that made the thread, whereas subagent and advisor threads show `null` there. The thread name `anthropic.advisor` marks an advisor consultation. Whatever the origin, the event that reports the new thread is `session.thread_created`.